Anthropic's enterprise deployment guide for Claude Cowork, announced April 29, 2026, explains how to choose a first use case and how to structure a pilot evaluation. It also lays out a roadmap for the wider rollout, covering six months and moving an organization from champion teams to organization-wide deployment.